**Q: We're moving our Claude workload from the first-party API to Microsoft Foundry. What replaces the US-only setting we had on each request?**

A deployment type replaces it. On the first-party Claude API, you get US-only inference by sending `inference_geo: "us"` on a Messages API request (Claude 4.6 and later models). On Claude in Microsoft Foundry, `inference_geo` is not applicable, so that request parameter isn't the control to carry over.

For Foundry deployments hosted on Azure, use the **US Data Zone Standard** deployment type, which keeps inference within the United States. The decision therefore moves from the individual request to the deployment. The option is tied to deployments hosted on Azure, so check that yours is one of them.